**Q: I follow education technology in East Africa, and a colleague mentioned that Pratham and Anthropic have been looking at Kenya and Rwanda. Is that right?**

Your colleague has it right. Anthropic's customer story on Pratham, the education nonprofit founded in India, said that the two organizations were exploring geographic expansion to Kenya, Rwanda, and communities across the Global South. The word used was "exploring," so the story described expansion under consideration and did not announce a launch in those countries.

Geography was one of two areas named. Pratham and Anthropic were also said to be exploring educational digital public infrastructure, including knowledge graphs.